**Q: I keep hearing people mention Claude Code. What is it, in plain terms, and what does it actually do for a developer?**

Claude Code is an agentic coding tool that lives in your terminal. The README of the anthropics/claude-code repository on GitHub describes it as a tool that understands your codebase and helps you code faster. It names three kinds of work that Claude Code takes on: executing routine tasks, explaining complex code, and handling git workflows. All of this is driven through natural language commands, so a developer describes what they want in ordinary words. To start it once installed, you go to your project directory and run `claude`.